**Variables from an install step vanish before Claude's commands run**

Sofia's install script exports `NODE_ENV` and runs as a Claude Code `Setup` hook when she launches `claude -p --init`. The Bash commands that Claude runs afterward don't see the variable, so she has been repeating it in every prompt.

`Setup` hooks have access to `CLAUDE_ENV_FILE`, an environment variable holding a file path. Variables written to that file persist into subsequent Bash commands for the session, just as they do for `SessionStart` hooks:

```bash
#!/bin/bash

if [ -n "$CLAUDE_ENV_FILE" ]; then
  echo 'export NODE_ENV=production' >> "$CLAUDE_ENV_FILE"
fi

exit 0
```

Appending with `>>` preserves variables that other hooks have set. One exception applies: a hook that runs in PowerShell, through `"shell": "powershell"` or by default on Windows without Git Bash, doesn't get `CLAUDE_ENV_FILE`.